**Which object has `latest_heartbeat_at`, `stop_requested_at` and `secret`**

A JSON object with six fields ending in `_at` (`acknowledged_at`, `created_at`, `latest_heartbeat_at`, `started_at`, `stop_requested_at` and `stopped_at`) plus `id`, `data`, `environment_id`, `metadata`, `secret`, `state` and `type` is a work item. That set of fields appears on the item in the sample response for listing an environment's work on the Claude API. The item type is `BetaSelfHostedWork`, and the beta endpoint that returns an array of them is List Work Items, `GET /v1/environments/{environment_id}/work`.